`InputSchema()` describes the input that a tool expects, but with `EagerInputStreaming` on the Claude API Go SDK's beta streaming tool runner it offers no guarantee about the input that the handler receives. The runner, created by `client.Beta.Messages.NewToolRunnerStreaming`, doesn't validate input against the schema. A handler that treats its input as already conforming relies on a check that never ran, so it should verify the input itself.